**Postmortem exercise: the request that went to the wrong customer's workspace**

*This invented scenario concerns Claude Models on Google Cloud (Anthropic managed).*

**Setup.** A service runs in one Google Cloud project and keeps one workspace per customer. A workspace is a grouping that keeps resources apart inside the project's Anthropic organization.

**What happened.** A lookup bug returned customer B's workspace ID while the service was handling customer A. On this platform a request names its workspace in the base URL, so the call went to B's workspace, and it was permitted.

**Why IAM allowed it.** IAM (identity and access management) roles are granted on the project, which makes a role valid for every workspace in that project. The workspaces held each customer's resources separately, but they never limited who could read, use or manage those resources. With a workspace for each customer, separation depends on the application sending the right workspace ID.

**Rejected fix.** An engineer suggested removing the service from B's member list in the Claude Console. That control isn't part of this platform. Google Cloud's IAM governs who can call the API in a workspace, and members and workspace roles aren't assigned, even in the Console. Claude Platform on AWS likewise leaves workspace access to the cloud provider's IAM.

**Actions.**
1. Correct the customer-to-workspace lookup and test it, because that code is what separates customers within the project.
2. Move any resources that a person or service must not reach into a separate Google Cloud project.
3. Plan setup time for that move. Each project comes with its own Anthropic organization, so the account setup is repeated per project, beginning at step 2 (enabling the services).